Chat sharing in Claude creates a snapshot of a conversation and gives it a direct link that can be passed to other people. It is something a user chooses to do, because chats with Claude are always private by default. The snapshot holds the messages sent before the chat was shared. On Team and Enterprise plans, chats can't be shared publicly. By default, users on those plans share only with members of their own organization, although an admin can allow them to invite specific people outside it.